**Who cleans up tool data on our own servers?**

*We host the sandbox ourselves for Claude Managed Agents. Two things puzzle me: who is responsible for the tool inputs and outputs that pile up on our machines, and why do some `agent.tool_use` events appear to hang?*

The first is your call. With a self-hosted sandbox in Claude Managed Agents (beta), the copies of tool inputs and outputs on your own infrastructure are yours to retain or delete, so set whatever cleanup schedule suits you.

On the second: in a self-hosted sandbox, an `agent.tool_use` event can be waiting for your sandbox to return the tool's result. When one appears stuck, check whether your sandbox has sent that result back.